**I'm new to the Claude API. Can I give Claude a file of my own to run code on, and does every request have to start from a blank environment?**

You can supply a file, and you don't have to start fresh every time. Claude's code execution tool supports both file upload and container reuse. File upload covers your first need, which is getting your file to the tool. Container reuse covers the second: a container is the environment that the code runs in, and the tool lets you use one again. The Code Execution documentation page on platform.claude.com explains both features, along with how to set the tool up and how to handle its responses.